Last spring, a regional soccer league connected its fixtures server to Claude, let the installer create the certificates, and revoked the installer's credential afterward. Now a decrypting gateway is arriving on the league's network, and the administrator assumes the installer's container can be ignored.

It can't. In an MCP tunnel in Claude Enterprise, an install that uses a setup token behind a TLS-intercepting forward proxy follows this rule for the forward proxy's certificate authority (CA):

- **Exempt the tunnel client:** add the CA to `tunnel-gateway`, which runs the setup component and `mcp-proxy`.
- **Inspect all connections:** add it to both `tunnel-gateway` and `tunnel-client`.

The league's running install got its CA from the setup component, so the rule still applies after the token is revoked. A later setup run can fail without the forward proxy's CA. The administrator builds `tunnel-gateway` under either choice.